**Which Ruby version do I need to follow the MCP weather server tutorial?**

*Q: I'm about to start the Ruby track of the "Build an MCP server" tutorial. My laptop has an older Ruby install. Is that fine, or do I need to upgrade?*

A: For the Ruby weather server in the 2026-07-28 version of the Model Context Protocol (MCP) docs, you need Ruby 3.4 or higher. You also must use the Ruby MCP SDK at version 1.6.0 or higher. Check what you have installed before going further:

```bash
ruby --version
```

If that prints anything below 3.4, upgrade Ruby first. The SDK minimum is a separate requirement, so confirm that your project uses Ruby MCP SDK 1.6.0 or newer as well.